A first Python call to Claude Opus 5.6 on Claude Platform needs three keyword arguments: `model`, `max_tokens`, and `messages`, a list of dictionaries that each hold a `role` and `content`. What comes back is a message object whose `content` attribute carries the answer.

```python
import anthropic

client = anthropic.Anthropic()
message = client.messages.create(
    model="claude-opus-5-6",
    max_tokens=1024,
    messages=[{"role": "user", "content": "Suggest a name for a bakery"}],
)
print(message.content)
```

The library providing `anthropic.Anthropic()` and `messages.create` is the Anthropic Python SDK, which the command `pip install anthropic` puts in place.